**Q: Dealpuffin coupon sync: which billing providers?**

Stripe, Paddle and Polar. Those are the three providers that the Dealpuffin plugin's listing in the Claude marketplace names where it says that the plugin helps founders "sync billing coupons (Stripe, Paddle, Polar)". Dealpuffin is described there as a coupon marketplace for SaaS (software as a service) early adopters, and coupon syncing is one of its founder features, alongside listing products, publishing deals, attaching verified proof points and managing reviews. According to the listing, syncing runs through the Dealpuffin skill and remote MCP (Model Context Protocol). One of the plugin's listed tools is named `connect_coupon_provider`.